**I keyed my subagent "retrying" badges by `tool_use_id`, since that's surely unique per subagent. Now badges disappear at random when several subagents run in parallel. What's wrong? (TypeScript Agent SDK)**

The key is wrong. Parallel subagents launched from a single assistant turn share the same `tool_use_id` on their `tool_progress` messages, so an update from one subagent can wipe the badge that belongs to another. Key the indicator by `parent_tool_use_id` instead, because that value is unique to each subagent.

In practice, when a `tool_progress` message carries `subagent_retry` (the object present while a subagent waits out an API error backoff, available on Agent SDK v0.3.214 or later), store or update the badge under that message's `parent_tool_use_id`.